`stop_reason` is the response field that steers an agent loop, the repeated exchange of tool requests and results in Claude API computer use (`computer_toolset_20260801`). A value of `tool_use` means the response holds member tool calls, which are individual desktop actions such as `left_click`, and the application must run and answer them:

```json
{"stop_reason": "tool_use"}
```

When a model such as `claude-opus-5-6` has determined that the task is complete, it instead returns a text response to the user.